# Worked example: two ways to hand MCP resources to the Claude API

A Python application runs its own Model Context Protocol (MCP) client. The server offers two resources: a text document that `claude-opus-5-6` should summarize now, and a JSON file that should be uploaded. The Anthropic Python SDK has one client-side helper for each job in `anthropic.lib.tools.mcp`. In the code, `client` is an `AsyncAnthropic()` instance and `mcp_client` is an initialized MCP `ClientSession`.

The document goes into the message itself. `mcp_resource_to_content` turns the resource into a content block, which sits in the user message's `content` list beside an ordinary text block:

```python
from anthropic.lib.tools.mcp import (
    mcp_resource_to_content,
    mcp_resource_to_file,
)

resource = await mcp_client.read_resource(uri="file:///path/to/doc.txt")
response = await client.beta.messages.create(
    model="claude-opus-5-6",
    max_tokens=1024,
    messages=[
        {
            "role": "user",
            "content": [
                mcp_resource_to_content(resource),
                {"type": "text", "text": "Summarize this document"},
            ],
        }
    ],
)
```

For the JSON data, `mcp_resource_to_file` produces a file object that `client.files.upload` accepts. The new file's ID is in `uploaded.id`:

```python
file_resource = await mcp_client.read_resource(uri="file:///path/to/data.json")
uploaded = await client.files.upload(file=mcp_resource_to_file(file_resource))
print(uploaded.id)
```

Conversion is not guaranteed to succeed. If an MCP value is something the Claude API doesn't support, the conversion functions fail with `UnsupportedMCPValueError`. An unsupported content type, an unsupported MIME type or a resource link can each cause it. A resource link has a direct remedy: resolve it with your MCP client first, then convert what comes back.

Porting the example changes the error's name in some languages. Java and C# throw `AnthropicInvalidDataException`, while Go returns an `UnsupportedValueError` as an error value and throws nothing.